The Zoom plugin's Rivet SDK runbook, in `anthropics/knowledge-work-plugins`, closes its "Fast Decision Tree" with two branches for `@zoom/rivet` apps. Multi-module collisions point to duplicate ports or to shared env keys that are incorrectly mapped. Lambda flow issues point to a receiver type mismatch or a missing `webhooksSecretToken`, the credential that the runbook lists for webhook verification.